# Diagnosing Console Errors from the Zoom Windows Listener Templates

An app built on the C++ listener templates in the Zoom plugin's Windows Meeting SDK reference (a partner-built Claude plugin in Anthropic's knowledge-work-plugins repository) writes its failures to `std::cerr`. Each message can be traced to a handler and a code.

**If the message concerns authentication,** it came from `onAuthenticationReturn` in `AuthServiceEventListener`:

- "SDK Key or Secret is empty" corresponds to `AUTHRET_KEYORSECRETEMPTY`.
- "JWT token is invalid" corresponds to `AUTHRET_JWTTOKENWRONG`.
- "Authentication timeout" corresponds to `AUTHRET_OVERTIME`.
- "Authentication failed: " followed by a value means an `AuthResult` code that has no dedicated case.

**If the message begins "Meeting status: FAILED",** it came from `onMeetingStatusChanged` in `MeetingServiceEventListener`, and the number in parentheses is `iResult`:

```cpp
case MEETING_STATUS_FAILED:
    std::cerr << "Meeting status: FAILED (code: " << iResult << ")" << std::endl;
    if (onMeetingEnded) onMeetingEnded();
    break;
```

A call to `onMeetingEnded` does not by itself show which outcome occurred, because both `MEETING_STATUS_FAILED` and `MEETING_STATUS_ENDED` trigger it. A call to `onMeetingJoined` shows only that `MEETING_STATUS_CONNECTING` arrived; the callback tied to `MEETING_STATUS_INMEETING` is `onInMeetingCallback`. The remaining four handled statuses, `MEETING_STATUS_IDLE`, `MEETING_STATUS_WAITINGFORHOST`, `MEETING_STATUS_DISCONNECTING` and `MEETING_STATUS_RECONNECTING`, produce ordinary log lines with no callback. "Meeting status: UNKNOWN" marks a value beyond those eight.

**If the message is "Recording stopped - disk full",** `onRecordingStatus` in `MeetingRecordingCtrlEventListener` received `Recording_DiskFull`. Its other named cases, `Recording_Start`, `Recording_Stop`, `Recording_Pause` and `Recording_Connecting`, are not treated as errors.